Priya leads a backend team of six, and every code review brings the same complaints. One developer's Claude Code session names functions one way, another's writes commit messages differently, and each person has their own half-remembered list of rules. She wants a structured way to learn how to make Claude Code follow the team's conventions reliably.

The Claude Academy course "Introduction to agent skills" fits her goal. It shows how to teach Claude Code your standards once, using skills, so that it applies them consistently. A skill is written-down guidance that Claude Code reads automatically when a request matches it. Priya can take the course at https://academy.claude.com/courses/introduction-to-agent-skills, write the team's conventions as skills, and use the course's material on sharing skills through project repositories to get them to the other five developers.